**Giving a Claude Managed Agents session something to do**

After a Claude Managed Agents session has been created, the task reaches the agent as an event sent to that session, and the agent begins work on it right away. In Python, wrap the question in a text block, put the block in the `content` of a `user.message` event, and pass the event along with `session.id` to the beta method `client.beta.sessions.events.send`.

```python
question = "What's driving Q1 revenue?"
client.beta.sessions.events.send(
    session.id,
    events=[{"type": "user.message", "content": [{"type": "text", "text": question}]}],
)
```